The default workspace of a Linked billing OAuth app is where requests made with a customer's own access token run. Linked billing is a beta feature of Claude Platform OAuth that bills Claude usage in your product to each customer's Claude organization. The default workspace is a prerequisite when migrating customers from the deprecated `org:billing_attribution` scope: make sure that the app has one before those customers approve again for `billing:attribution offline_access`, the scopes that give them their own tokens.